Some failures end a thread's scripts immediately, but on the primary thread certain `exhausted` errors from a model request are handled as stops. In Claude Managed Agents (beta) with async tools, an `exhausted` error is a `session.error` event with that `retry_status` type, and at this kind of stop the scripts stay open through your next message. The two causes that the Managed Agents errors documentation lists for `model_request_failed_error` fall in this group, since each one is an `exhausted` error from a model request.